**So if I understand it, slack-gif-creator is more of a toolkit than a pack of ready-made animations and clip art?**

Yes. Anthropic's slack-gif-creator skill says it provides three things: knowledge of Slack's requirements and of animation concepts, utilities (GIFBuilder, validators and easing functions), and the flexibility to write the animation logic with PIL primitives, meaning basic drawing calls such as ellipses, polygons and lines. It also spells out what it leaves out. There are no rigid animation templates or pre-made functions, and no library of pre-packaged graphics is built in. Emoji font rendering is excluded as well, because the skill considers emoji fonts unreliable across platforms.